A sales manager is pressing for a number on a rush inquiry. The part description came back with a note that unexpected shapes turned up in the model, but the feature list looks complete, and he asks whether the team can price from it anyway.

Under the geometry estimate contract of the claude-for-manufacturing plugin (anthropics/claude-plugins-official), the answer is no. The contract's `document_integrity.result` field reports whether the Fusion document held geometry nobody asked for, which can happen because the Fusion connector can replay an earlier script into later calls until Fusion restarts. When the result is `foreign_geometry`, the estimate is not emitted as a usable estimate. The design step failed, and the estimate exists only to say so.

What he can read is the `detail` field, required whenever `result` is not `clean`, which states what was found.